`workspaces` is the required argument of `anthropic_telemetry_destination` (Anthropic Terraform provider) that chooses which of the organization's workspaces an OpenTelemetry destination covers. With `all`, it covers every current and future workspace. With `exclude`, it does the same but skips the workspaces listed. On Claude Platform on AWS, both options apply to every Region. A configuration can list at most 100 workspaces, so covering more than that takes `all`, or `exclude` naming the workspaces to leave out.

```terraform
workspaces = { all = {} }
```